**I switched Claude Code to Claude Opus 5.6 on Google Cloud's Agent Platform and never set a region for it, yet it seems to use my Opus 5.5 region. Expected?**

Yes, that's a fallback. When `VERTEX_REGION_CLAUDE_5_6_OPUS` is unset, Claude Code applies `VERTEX_REGION_CLAUDE_5_5_OPUS` to Claude Opus 5.6. Sonnet works the same way: with `VERTEX_REGION_CLAUDE_5_6_SONNET` unset, `VERTEX_REGION_CLAUDE_5_5_SONNET` applies to Claude Sonnet 5.6.

There is one exception for both. The 5.5 value isn't used for the 5.6 model if that value is global and you have set `CLOUD_ML_REGION`.

To give Opus 5.6 or Sonnet 5.6 its own region, set its 5.6 variable. Both were added in Claude Code v2.1.354.